The logs of a podcast show-notes generator contain one unhelpful line: `Authentication failed`. Its developer has added more logging around the Claude API client twice and learned nothing new about why the service's SPIRE identity is refused.

A failed Workload Identity Federation token exchange can return an opaque response: status `401`, type `authentication_error`, message `Authentication failed`. The explanation is in the Claude Console. The authentication history page at `platform.claude.com/keys/workload-identity?tab=history` shows the deny reason, so that is the place to look after this error.

With the reason in hand, she can compare the claims in her JWT-SVID (the signed identity token the workload presents) against the federation issuer and federation rule. On the SPIRE side, the most frequent cause is that SPIRE Server's `jwt_issuer` differs from the URL registered as the federation issuer.